A warehouse technician reported falsified inspection records and was later demoted. He says the demotion was payback, and the logistics company's lawyer must work out what evidence to assemble.

Anthropic's employment-legal plugin, in the claude-for-legal repository, treats this as a whistleblower matter: retaliation for protected activity. Its internal-investigation skill has Claude generate the whistleblower sources checklist, which starts with the complainant interview and the original complaint or tip, in written form if it exists.

Two sets of records are listed separately. One concerns the underlying allegation, "the thing complainant blew the whistle on". The other concerns any adverse action taken against the complainant after the protected activity, here the demotion. The checklist calls for decision-maker interviews with whoever made the adverse action decision, has a further item for respondent/decision-maker interviews, and includes email and messaging review of decision-makers in the relevant timeframe.